Three namespaces in the Anthropic C# SDK for the Claude API have `Beta` in their names, and `Anthropic.Models.Beta` is the one that holds shared beta constants. It is separate from `Anthropic.Models.Beta.Messages`, which holds beta request and response types such as `BetaMessage`, and from `Anthropic.Helpers.Beta`, which holds beta helper utilities such as `BetaToolRunner`.

```csharp
using Anthropic.Models.Beta;          // shared beta constants
using Anthropic.Models.Beta.Messages; // beta request and response types
using Anthropic.Helpers.Beta;         // beta helper utilities
```